A gym chain's membership chatbot already holds its cancellation policy as a string in the database. The developer pastes it into the prompt with "quote your source," then parses the quotes by hand.

Claude API citations handle this with a plain text document, which can be supplied inline or by a Files API `file_id`. Since the text is already in memory, inline needs no upload. The Messages API `document` block uses a `text` source:

```json
{
  "type": "document",
  "source": {
    "type": "text",
    "media_type": "text/plain",
    "data": "Plain text content..."
  },
  "title": "Document Title",
  "context": "Context about the document that will not be cited from",
  "citations": { "enabled": true }
}
```

The policy string goes in `data`. The optional `title` and `context` fields are passed to the model but are not used toward cited content.